**Proposing compared with writing in the Common Room watchlist skill**

The watchlist skill in the partner-built Common Room plugin (repository anthropics/knowledge-work-plugins) monitors a seller's accounts and champions. It ends in two stages that work under different rules: one ranks and proposes, the other writes.

| | Rank and present | Write what's approved |
|---|---|---|
| What selects the items | A ranking by recency, signal strength, fit and deal stage | The seller's picks |
| Scope | Leads with the three to five changes most worth acting on | Only the rows the seller picked |
| What the seller gets | A report with a next step for each leading change | An account of what was written and anything rejected, with the reason |

Two kinds of account change show how the proposals differ. An intent or engagement spike points outward, toward the person showing interest. The skill proposes researching the account with the account-research skill or drafting outreach to the person engaging with the compose-outreach skill. A departure points at the gap left behind. When a buyer or champion has left, the proposal is a note on the account and a buying committee check, which also uses account-research.

A proposal in the report is not yet a change in the workspace. The note about a departed buyer, for example, is a write, so it waits on the same conditions as any other: the seller picks the row and approves what will be written. Claude is instructed to write only then, and afterwards to say what went through and why anything was rejected.